**Q: Built my Claude XML agent chain in LangChain. What's the step between that and running it?**

Wrap it in an `AgentExecutor`. The Claude Cookbook's Python tutorial "Claude RAG agents with LangChain v1" (March 14, 2024, langchain 0.1.11) imports the class from `langchain.agents` and passes it the agent object together with the original tools list:

```python
from langchain.agents import AgentExecutor

agent_executor = AgentExecutor(agent=agent, tools=tools, verbose=True)
```

In this call, `agent` is the chain built with LangChain Expression Language, and `tools` is the list of tool objects, defined in the tutorial as `tools = [arxiv_search]` for its arXiv paper search tool. The executor takes that list itself, not the name-and-description string that was inserted into the prompt.